**`--settings` and `--setting-sources` with `claude agents`**

`--settings <file-or-json>` overrides settings, and `--setting-sources <sources>` loads only the named settings sources. Passed to `claude agents` in Claude Code, each flag affects both agent view (the research preview screen for background sessions) and the sessions dispatched from it.

```bash
claude agents --settings ./ci-settings.json --add-dir ../shared-lib
```

The value of `--settings` can be a file path or an inline JSON string. A path has to point to an existing file, or Claude Code exits with `Settings file not found`.